Players of a complicated board game ask an iOS 27 companion app to settle rules disputes, and each question travels with the same long rulebook. The developer hunts through the Swift API for a way to mark the rulebook as reusable and to keep it stored for a whole game night.

The mechanism in question is prompt caching, the reuse of repeated prompt content across requests. Claude for Foundation Models, the beta Swift package that brings Claude to Apple's Foundation Models framework, applies prompt caching on its own, so the app writes no code to switch it on.

What the developer cannot do is tune it. The cache TTL (how long a cached entry lives) and breakpoint placement (where in the prompt the cached part is marked) are not configurable, because Apple's provider protocol has nothing to express them with. The app simply sends its prompts through `LanguageModelSession` as usual.